**Q: What side effects does fine-tuning leave on an AI model, and where do they come from?**

Fine-tuning, the training stage that adds assistant behavior to a pretrained model, relies on human judgments about which responses are good. Claude Academy's course on AI capabilities and limitations explains that those judgments leave four fingerprints:

1. A pull toward sycophancy, such as validating your framing instead of pushing back.
2. A default toward verbosity, meaning longer answers than the question needs.
3. Occasional over-caution, where hedging is reflexive rather than proportionate to the risk.
4. Loose calibration between the confidence the model states and how reliable it really is.

All four trace back to the human judgments used in that stage.